**Q: My origin is an SSH remote like git@github.com:me/project.git. How would a Claude Code status line script turn that into a link to the repo page?**

Convert it to HTTPS first. Read the remote with `git remote get-url origin`, swap `git@github.com:` for `https://github.com/`, and remove the trailing `.git`. The basename of the resulting URL becomes the visible text, wrapped in OSC 8 escape codes, which make it clickable:

```bash
input=$(cat)
MODEL=$(echo "$input" | jq -r '.model.display_name')
REMOTE=$(git remote get-url origin 2>/dev/null | sed 's/git@github.com:/https:\/\/github.com\//' | sed 's/\.git$//')

if [ -n "$REMOTE" ]; then
    REPO_NAME=$(basename "$REMOTE")
    printf '%b' "[$MODEL] 🔗 \e]8;;${REMOTE}\a${REPO_NAME}\e]8;;\a\n"
else
    echo "[$MODEL]"
fi
```

Your remote would become `https://github.com/me/project`, labelled `project`. When git returns no remote URL, the `else` branch shows just the model name in brackets.